**Exercises with solutions: Claude prompt caching in Python, prices and platforms**

Prompt caching reuses a prompt's already processed prefix: a cache write stores it and a cache hit reads it back.

**Exercise 1.** Using the Python SDK, send a request to Claude Opus 5.6 that caches without marking any individual block, then display the usage.

*Solution.*

```python
import anthropic

client = anthropic.Anthropic()
rulebook = open("tournament_rules.txt").read()

response = client.messages.create(
    model="claude-opus-5-6",
    max_tokens=1024,
    cache_control={"type": "ephemeral"},
    system=rulebook,
    messages=[{"role": "user", "content": "How are ties resolved?"}],
)
print(response.usage.model_dump_json())
```

This is automatic caching. Everything through the last cacheable block is cached, and later requests with the same prefix reuse it with no further code.

**Exercise 2.** Which costs less per million tokens to read from cache: Claude Sonnet 5.6 or Claude Haiku 4.5?

*Solution.* They tie at $0.10. Their other rates differ: Claude Sonnet 5.6 is $2 base input, $2.50 for 5-minute writes and $4 for 1-hour writes, while Claude Haiku 4.5 is $1, $1.25 and $2.

**Exercise 3.** Price a 1-hour write and one hit for a 50,000-token prefix on Claude Fable 5.2 and on Claude Opus 5.

*Solution.* Claude Fable 5.2 charges $8 input, $10 for 5-minute writes, $16 for 1-hour writes and $0.20 for hits, as does the limited-availability Claude Mythos 5.2, giving $0.80 plus $0.01. Claude Opus 5 charges $5, $6.25, $10 and $0.50, giving $0.50 plus $0.025.

**Exercise 4.** Is prompt caching limited to the Claude API?

*Solution.* No. It is also stable on Microsoft Foundry, Claude Platform on AWS, Amazon Bedrock, Amazon Bedrock (bedrock-runtime), and Claude Models on Google Cloud in both the Anthropic managed and Google managed forms.